A successful save doesn't prove that your servers or coworkers will keep their access to a Claude Platform or Claude Enterprise organization, nor that you will when connecting from somewhere else later. Only one address gets tested, namely your current one, and the purpose is to keep you from locking yourself out. That narrow test is what the settings page for the IP allowlist (beta) performs at save time.